# The Meeting SDK iOS 5-Minute Preflight Runbook: An Overview

The partner-built Zoom plugin for Claude helps plan, build and debug Zoom integrations. Among its files is the Meeting SDK iOS 5-Minute Preflight Runbook, kept at `partner-built/zoom-plugin/skills/meeting-sdk/ios/RUNBOOK.md` in the GitHub repository anthropics/knowledge-work-plugins. It is meant to be used before deep debugging of a Zoom Meeting SDK integration on iOS.

The runbook describes itself as an operational convention that is recommended, not as a required skill file. The entrypoint of the skill is `SKILL.md`.

Its checks run in this order:

1. Integration surface
2. Required credentials
3. Lifecycle order
4. Event/state handling
5. Cleanup and upgrade posture
6. Quick probes
7. A fast decision tree
8. Source checkpoints

The opening check, on the integration surface, asks what kind of integration is being examined. The developer confirms that the app follows a Meeting SDK embed path for iOS and does not rely only on a REST `join_url`. Wrapper platforms, which the runbook lists as Web, React Native and Electron, need additional runtime and bridge checks.

A warning about versions comes ahead of all eight steps: SDK and API names can drift from one version to another, so current names should be validated against the docs or raw docs before release. The final step, source checkpoints, says where to look. It lists two official locations, https://developers.zoom.us/docs/meeting-sdk/ios/ and https://marketplacefront.zoom.us/sdk/meeting/ios/annotated.html, along with two raw-docs folders in the repository, `raw-docs/developers.zoom.us/docs/meeting-sdk/ios/` and `raw-docs/marketplacefront.zoom.us/sdk/meeting-sdk/ios/`.